**`organization_role` parameter of Update Service Account (Claude API, beta)**

`organization_role` is an optional body parameter of the Update Service Account endpoint that replaces the org-level role of a service account, a named non-human identity in an organization. The two role values are `"admin"` and `"developer"`. Omitting the parameter or sending `null` leaves the role unchanged.

```json
{ "organization_role": "developer" }
```

Setting it to `admin`, even when unchanged, may need an interactive credential (a user OAuth token or a Console session).